**Q: Curious hobbyist here! Can an outsider like me actually read the instructions Claude Opus 5.5 is given in the consumer apps, or is that kept under wraps?**

You can read them. Those instructions are called a system prompt, and the one Claude Opus 5.5 uses on claude.ai and in the Claude apps is published in the Claude Platform release notes:

https://platform.claude.com/docs/en/release-notes/system-prompts/claude-opus-5-5

Keep its scope in mind as you read: it is the prompt for claude.ai and the Claude apps, and the page is for Claude Opus 5.5 in particular, as the end of the URL shows. If your real goal is writing your own prompts for this model, a separate guide, "Prompting Claude Opus 5.5", covers its behavioral differences and prompting patterns.